After adding head-to-head grading to a Claude-powered real-estate listing writer, a developer finds that the results report is broken. She had left the win column empty for the original version, reasoning that it has nothing to be compared with.

In a pairwise eval, a judge model picks between a variant's output and a baseline's, and the comparative metric records the result. The baseline is the reference variant, and a primary metric that is missing on the reference variant breaks the report. The baseline rows themselves should therefore carry the metric at its neutral value:

```
win = 0.5
```

She writes that value on every baseline row, while rows for later prompt variants hold the judge's results against the baseline. The primary metric is then present on the reference variant as well as the others.